**Tamper-resistant Claude Code policy for Macs and Windows PCs**

*We manage a mixed fleet and use Amazon Bedrock. I'd like to push Claude Code policy at the OS level so that regular users can't edit it. Where does it go?*

On macOS, Claude Code reads OS-level managed policy from the `com.anthropic.claudecode` plist. On Windows, it reads the registry key `HKLM\SOFTWARE\Policies\ClaudeCode`. Writing to either location takes admin privileges, which is what makes them resist tampering. Your use of Amazon Bedrock is no obstacle, since both locations work with any API provider. They hold high priority among Claude Code's managed settings sources, ranking below only server-managed settings.